# Troubleshooting: Claude in Chrome stops working after `managed-mcp.json` is deployed

**Applies to:** Claude Code terminal sessions on devices where an administrator has deployed `managed-mcp.json`, the file that gives the organization exclusive control over MCP servers.

**Symptoms**

- The prompt to install the Chrome extension never appears.
- A user who turned on Chrome by default gets a session without it, and no warning is printed.
- For a user who could otherwise run Claude in Chrome, `claude --chrome` exits at startup, and the error names `allowClaudeInChromeWithManagedMcp`.

**Cause**

All three are default behavior. Once `managed-mcp.json` is in place, Claude Code blocks its built-in Claude in Chrome server in terminal sessions.

**Fix**

An administrator adds this to the device's own managed settings:

```json
{
  "allowClaudeInChromeWithManagedMcp": true
}
```

**If Chrome is still blocked, check in this order**

1. **Version.** The setting needs Claude Code v2.1.282 or later.
2. **Location.** Claude Code looks for this key in three device-level places only: a plist deployed by MDM, an HKLM registry key, or a system `managed-settings.json` file. Use whichever of these Claude Code selects on that device. An organization that delivers the rest of its policy through server-managed settings still has to place this key on the device, because it is not read from server-managed settings.
3. **Denylist.** `deniedMcpServers` is the list of servers that Claude Code blocks. If it has an entry for `claude-in-chrome`, the server stays blocked even when `allowClaudeInChromeWithManagedMcp` is `true`. Remove that entry if Chrome should run.